Consider two short sentences: "Use a warm, collaborative tone. Acknowledge the user's framing before answering." The first sets the tone, and the second asks the model to recognize how the user put the question before it replies. They belong in the prompt of a product with a warmer or more conversational voice running on Claude Opus 4.8, a model whose long-form prose otherwise tends to be direct and opinionated.